**Delivering a workbook as a file artifact**

Anthropic's financial-services repository distinguishes two ways of handing over an Excel workbook. One is to edit a live workbook through the `mcp__office__excel_*` tools. The other is to produce a file artifact, a workbook saved to disk. In a headless run, also called managed-agent or CMA mode, where the deliverable must take the second form, the earnings-reviewer plugin supplies the skill for the job: xlsx-author.